**Anthropic's daily bucket check also looks at settings**

Anthropic's daily check of a customer-owned storage bucket can fail for reasons other than broken writes. A changed setting fails it too, and an added lifecycle rule is one example. So when the Claude Admin API (beta header `efs-2026-10-01`) shows `status.healthy` as `false` while writes continue to succeed, review what was recently altered in the bucket's configuration.